The role picker in a construction firm's internal request form shows the right number of entries, each with an empty label. Site managers use it to ask for Claude Enterprise access, and the developer fills it from the organization's RBAC roles, meaning the roles used for role-based access control.

Her code takes each label from `name`. Listing or retrieving RBAC roles on API version `2026-10-21` returns `display_name`, and the old `name` field is no longer included. Newer SDK and `ant` CLI releases send that version by default, and nothing raises an error about the missing field.

Pointing the label at `display_name` repairs the picker, and any code that retrieves a single role needs the same edit. In the Python SDK, the accessor is `client.beta.organization.rbac_roles`. The credential is a scoped key that the primary owner creates in claude.ai, and custom-role reads use the `read:members` scope.